New to a dental supply distributor, a developer is asked to report Claude spending by accounting label and wonders whom to ask for access.

The person to ask is the Claude Enterprise organization's primary owner, who turns on the Analytics API and creates the key. Reports by project tag, a beta part of the Usage and Cost Analytics API that groups spend by labels on claude.ai projects, require an Analytics API key with the `read:analytics` scope. If the distributor has a parent organization, that parent's key is no substitute: it can't report by project tag.

Once the key arrives, the developer stores it in the `ANTHROPIC_API_KEY` environment variable. The Python SDK client then needs no key in the code:

```python
client = anthropic.Anthropic()
```